A data engineer at a logistics firm has been asked to copy customer records out of HubSpot into the company's reporting database. She only needs to read the data, and before writing any code she wants to settle which fields to request, how records link to each other, and how to fetch large result sets.

That planning stage is the job of hubspot-crm-api-readiness, a skill in the HubSpot Skills - Automations.app plugin, which is listed in the Claude marketplace. It plans read-only data pulls from the HubSpot CRM API. The plan covers object associations (the links between records), property selection (which fields to ask for), pagination (retrieving results a page at a time), and limits. Its stated scope is read-only pulls, which matches her task.

She adds the plugin with "Add to Claude" on its listing, which includes this skill.